Amara maintains a client for a clinic-scheduling app. Her parser assumes that every successful reply to a tool invocation is the tool's finished output, so it reaches straight for the list of content.

That assumption is too narrow for the Model Context Protocol (MCP), version 2026-07-28. The server's successful response to a `tools/call` request is a `CallToolResultResponse`:

```ts
interface CallToolResultResponse {
  jsonrpc: "2.0";
  id: RequestId;
  result: InputRequiredResult | CallToolResult;
}
```

The envelope has three fields, `jsonrpc`, `id` and `result`, and the last one is a union of two types. A success response may hold a `CallToolResult`, which is the result with the `content` array, or it may hold an `InputRequiredResult`. Amara's client has to handle both possibilities, so it should work out which kind of result arrived before reading it as a `CallToolResult`.